Owen writes software for a bicycle repair chain. His agent has a function called `inv_lookup` that only reports stock levels. He wants it to carry a friendlier label than that terse identifier, and he wants to declare that calling it changes nothing.

Two fields of `ToolAnnotations`, the Python Agent SDK's class for behavioral hints, cover both wishes. `title` is a human-readable title for the tool and defaults to `None`. `readOnlyHint` defaults to `False`; setting it to `True` states that the tool does not modify its environment.

```python
from claude_agent_sdk import tool, ToolAnnotations


@tool(
    "inv_lookup",
    "Report the stock level of a part",
    {"part": str},
    annotations=ToolAnnotations(title="Inventory lookup", readOnlyHint=True),
)
async def inv_lookup(args):
    return {"content": [{"type": "text", "text": f"Stock for {args['part']}"}]}
```

Both fields are optional. They are hints, which clients shouldn't rely on for security decisions.